# Briefing: What `phone:read:admin` Can Inventory in a Zoom Phone Account

Zoom's classic OAuth scope `phone:read:admin` is a named permission described as "View all users' phone information". The Classic OAuth Scopes reference in the Zoom plugin, published in Anthropic's knowledge-work-plugins repository, lists its APIs. Four groups of them describe what an account contains.

**Numbers and carriers.** List phone numbers and Get a phone number read the numbers themselves. Ported numbers have List ported numbers and Get ported numbers details. Peering has List peering phone numbers and List carrier peering phone numbers. List BYOC SIP trunks and List SIP groups are in this group as well.

**Hardware and provisioning.** The scope includes List devices, Get device details and List Smartphones. It reads provision templates, firmware update rules, and common areas with their settings, and it includes List updatable firmwares and List activation codes. Zoom Rooms appear in two ways: those under a Zoom Phone license and those without Zoom Phone assignment.

**Emergency and location data.** Emergency addresses and emergency service locations are readable, along with List default emergency address users and List nomadic emergency services users. Location APIs include List tracked locations, List real time location for users, List real time location for IP phones, List detectable personal location users and List users permission for location sharing.

**Administration.** The remaining structure covers phone users, phone sites, phone roles and their members, setting templates, calling plans and billing accounts. Directories, external contacts, blocked lists, alert settings, SMS campaigns and the account's Zoom Phone settings are also readable under this scope.